After a day of calls with prospects, account executive Ngozi still has to record each conversation in her company's CRM, the customer relationship management system where the team tracks its deals. She puts it off until Friday, and her manager keeps asking why the records are behind.

Logging sales calls to a CRM is one of the jobs that Claude in Chrome can be used for. Claude Academy lists it as the use case "Log sales calls to your CRM", tagged Sales, with a time of 10 minutes. Ngozi finds it by opening academy.claude.com/use-cases and going to the heading "More ways to use Claude". That group holds the Claude in Chrome examples, and the Sales tag marks the one that matches her work.